**A request body that arrives too slowly**

If the body of a request to `POST /v1/organizations/claude_code/managed_settings/configuration` is not fully received in time, no change is made to the Claude Code managed settings. Shrinking the body or using a faster connection addresses the problem. This beta endpoint, limited to Claude Enterprise organizations, answers with HTTP 400 and the code `request_body_timeout`. The same status is used for `cmek_key_disabled`, while `sandbox_egress_restricted` comes with 403. A client tells these codes apart by reading `error.details.error_code` in the response body.